During a yearly cleanup, platform administrator Mei finds `claude-opus-4-5` hard-coded in a nightly reporting job that nobody has touched in months. She has to decide whether it belongs on her list of required changes.

It does. In the Claude Messages API, the `model` value `claude-opus-4-5` is deprecated and will reach end-of-life on January 22, 2027. The recommended migration target is `claude-opus-5-5`, described as powerful intelligence for coding, knowledge work and long-running agents. The dated value `claude-opus-4-5-20251101` carries the same deprecation, date and target, so her search should cover both strings. Before that date, Mei updates the `model` field in the job's `POST /v1/messages` body.

```json
{
  "model": "claude-opus-5-5",
  "max_tokens": 1024,
  "messages": [{"role": "user", "content": "Write tonight's report."}]
}
```